A shared HTTP helper at a crane-rental company attaches two dated strings to its admin requests. One goes on calls that list the organization's Claude plugins, and the other on calls that configure where telemetry is sent. A reviewer asks whether either is still needed.

Both are beta headers, which opt a request into a feature still in beta, and both stopped being required in mid-December 2026:

- `ce-plugins-2026-09-01`: the Plugins API left beta on December 14, 2026. A request without this header must include a valid `anthropic-version` header.
- `telemetry-destinations-2026-08-11`: OpenTelemetry export left beta on December 16, 2026, and the telemetry destinations API no longer required this header.

Before dropping the plugins header, the developer confirms that the helper sends `anthropic-version`. Dropping it also switched `content_scan.reason` values from hyphens to underscores, such as `credential_exposure` for `credential-exposure`, so comparisons need a check.